**Capping how long a wrapped MCP call can take (Python)**

*Searched the `EnvironmentWorker` arguments in our worker script for a timeout and came up empty. How do I limit a stuck MCP call?*

Set it on the MCP client. In a Claude Managed Agents (beta) self-hosted sandbox, the worker acts as the MCP client for wrapped tools, and in Python the setting is `read_timeout_seconds` on `ClientSession`:

```python
from datetime import timedelta
from mcp import ClientSession
from mcp.client.streamable_http import streamable_http_client  # mcp >= 1.24

async with (
    streamable_http_client(MCP_SERVER_URL) as (read, write, _),
    ClientSession(
        read, write, read_timeout_seconds=timedelta(seconds=60)
    ) as mcp_session,
):
    await mcp_session.initialize()
```

`MCP_SERVER_URL` is your server's address. With the timeout in place, a hung call becomes an error tool result instead of a stalled call, so the failure arrives sooner and is easier to understand.